A native start failure code, returned when a React Native app tries to start a Zoom meeting, can come from the ZAK token. Two conditions produce it, according to the Zoom plugin's React Native start-meeting example in Anthropic's knowledge-work-plugins repository: the ZAK is missing, or the ZAK has expired. The token in question is the value of `zoomAccessToken`, and the call that returns the code is `zoom.startMeeting` in `@zoom/meetingsdk-react-native`, the Zoom Meeting SDK's React Native wrapper.

```tsx
const zoom = useZoom();

await zoom.startMeeting({
  userName: 'host-name',
  meetingNumber: '123456789',
  zoomAccessToken: '<ZAK>',
});
```

`'<ZAK>'` marks where a real token goes; the other two strings are also placeholders.